**Can I keep the Claude API address out of the command line when provisioning an MCP tunnel? We configure containers through env vars.**

Yes, set `API_URL`. The `setup init` command for MCP tunnels on Claude Platform (research preview) takes the Claude API base URL either from its `--api-url` flag or from the `API_URL` environment variable. What you can't do is skip it: the value is required and has no default, so one of the two has to provide it. `setup init` is the subcommand of the `setup` binary, shipped in the `mcp-proxy` image, that creates or attaches to a tunnel and registers its CA certificate.